The MCP Progressive Disclosure Working Group, which explores the organization of Model Context Protocol (MCP) primitives, has two related groups. The Tool Annotations IG is related because annotation-based filtering and selection of primitives intersects with how primitives are organized and surfaced. The Skills Over MCP WG maintains the published Skills extension, and it is related because skill discovery and progressive disclosure overlap with grouping.